**Fixing a stale async result when history can't be edited**

Job 12 has finished, and its `running` block needs to be overwritten in a message that was already sent. An application managing its own `messages` array simply edits it. If the conversation lives on a Claude API message thread, no subsequent request can modify that message. The route there is to update a locally kept copy and start a new thread by replaying the corrected conversation into it.